AI fluency, as Lina Ochman defines it, is the ability to understand and use AI well. Ochman, Anthropic's Head of U.S. SMB, gave that definition in her September 10, 2026 article "What 1,000 small business owners taught us about AI." She wrote there that the Claude SMB Tour, a series of free half-day workshops Anthropic ran with its build partner Tenex in ten U.S. locations, opened her eyes to AI fluency as a barrier to AI adoption among small businesses.